To know how many of its bulk grant-summary requests worked, a nonprofit directory keeps a hand-rolled tally in its own database. The developer would rather read those numbers from Claude Platform.

The Message Batches API, which processes many Messages requests asynchronously, already supplies them. A Message Batch object contains `request_counts`, with five fields: `processing`, `succeeded`, `errored`, `canceled` and `expired`. Right after a batch of two requests is created, both sit in the first field:

```json
"request_counts": {
  "processing": 2,
  "succeeded": 0,
  "errored": 0,
  "canceled": 0,
  "expired": 0
}
```

The zero under `errored` says nothing yet about correctness, because validation errors are returned only when the whole batch has ended. In the Python SDK, `client.messages.batches.retrieve` fetches the batch again by its `id`.